**No more pasting screenshots into the team chat**

Whenever someone asks how much headroom a sailing-forecast app has, or what it has cost so far, one developer takes browser screenshots. The team wants a bot to post the numbers.

On Claude Models on Google Cloud (Anthropic managed), the Anthropic-run Claude API reached through a Google Cloud project, two APIs supply them:

* The **Rate Limits API** reads the organization's rate limits from code.
* The **Usage and Cost Analytics API** (beta) queries usage and cost data.

Both use the base URL without the workspace. The bot authenticates with Google Cloud credentials, because API keys aren't supported on this offering. Of the three predefined IAM roles, only `roles/claude.admin` allows the usage and cost calls.

Teammates who prefer a browser can open the Claude Console and check the **Rate limits** page (`platform.claude.com/spending/rate-limits`) and the **Usage** and **Cost** pages.